A music teacher testing a lesson app built by her nephew complains that when she presents her sheet music, her own screen appears in the viewing pane. The nephew wonders how to stop that.

The Zoom plugin's screen share guide for the Zoom Video SDK for Windows says an app should not subscribe to the local user's own share, since that user is the one sending it. It lists "Can see own share" as the result of not filtering self. Inside `onUserShareStatusChanged`, the app compares the sharing user `pUser` with `session->getMyself()` and returns early when they match:

```cpp
IZoomVideoSDKUser* myself = session->getMyself();
if (pUser == myself) {
    return;  // Don't subscribe to our own share
}
```

In the guide's fuller example, `session` comes from `sdk_->getSessionInfo()`. With this check, the teacher's app skips her own share.